Each new class of break that the checker for Anthropic's Terraform provider learns to catch should get a row in a mutation table, where a row pairs a single change with the findings expected from it. The table lives in `tfcompattest/toy_test.go` and is exercised against a small provider kept in `internal/toy`. A run lasts roughly a minute, requires Terraform 1.15.0 or later, and is skipped when `terraform` is missing from the `PATH`. This is the test suite of `tfcompat` in anthropics/terraform-provider-anthropic, started with:

```sh
go test ./...
```